Compliance API activities on Claude Platform have two timing figures. An activity can be queried through the Activity Feed within 1 minute of occurring, and it is retained for 6 years. Security posture activities are an exception to the first figure, because they can need more than 1 minute before they become queryable. Window polling and cursor-driven reads of the feed are both subject to these figures.